# Decision guide: a Claude Messages API response was cut short

Three values of `stop_reason`, the Messages API response field that reports why Claude stopped generating, indicate truncated output. Each has a different cause and a different remedy.

**First question: does the request enable Resumable Messages?** This beta feature lets a single turn span several requests. When it is enabled, Resumable Messages has its own handling, which replaces the standard steps for five stop reasons: `max_tokens`, `tool_use`, `pause_turn`, `refusal`, and `model_context_window_exceeded`. The advice below for the first two rows applies to requests that don't enable it.

**Second question: which limit ended the response?**

| `stop_reason` | What ended the response | Action |
| --- | --- | --- |
| `max_tokens` | The `max_tokens` limit set in the request | Raise the limit or continue the response. |
| `model_context_window_exceeded` | The model's context window filled up | Handle the output as truncated. |
| `server_timeout` (beta) | The API ended a Resumable Messages request at or before its server timeout | Handle the output as truncated, and resume if resumption is available. |

A `max_tokens` stop comes from a number that the developer chose. A request to `claude-opus-5-6` with `max_tokens=10` and the prompt "Explain quantum physics" leaves very little room for an answer. Either a higher value or a follow-up request that continues the response addresses it.

With `model_context_window_exceeded`, the ceiling is the model's context window. The text that came back shouldn't be presented as a complete answer.

The beta value `server_timeout` belongs to requests that have Resumable Messages enabled. Before trying to resume, inspect `stop_details.resumption` in the response. If its type is `available`, resume the turn. In either case, the content received so far is incomplete.